**I use Claude Code over SSH inside tmux. Can the PR badge be plain text?**

*I figured Claude Code would drop the link when it can't tell whether my terminal handles hyperlinks, but it doesn't seem to.*

It doesn't drop it. For the pull request badge in the footer (the "PR #446" style link on a branch with an open pull request), Claude Code renders a hyperlink even when it can't detect hyperlink support in your terminal. That failed detection is common over SSH or in tmux, which matches your setup. To get plain text instead, set `FORCE_HYPERLINK=0`:

```bash
FORCE_HYPERLINK=0 claude
```